The CMake template in the Zoom plugin's Meeting SDK Windows reference ends with two copy steps. A `POST_BUILD` custom command on the `YourApp` executable target copies the `SDK/x64/bin` directory, which holds the SDK DLLs, into the folder containing the built target. Separately, `configure_file` with `COPYONLY` places config.json in the project's `bin` folder.

```cmake
add_custom_command(TARGET YourApp POST_BUILD
    COMMAND ${CMAKE_COMMAND} -E copy_directory
    "${CMAKE_SOURCE_DIR}/SDK/x64/bin"
    $<TARGET_FILE_DIR:YourApp>
)

configure_file(
    ${CMAKE_SOURCE_DIR}/config.json
    ${CMAKE_SOURCE_DIR}/bin/config.json
    COPYONLY
)
```